Keeping a service-account credential out of an agent's container, while still letting the agent use the service, means changing who makes the request. In Claude Managed Agents the agent asks and your side acts: the process that reads the SSE (server-sent events) stream, called the orchestrator, holds the credential and runs the call once the agent's request is allowed. The same goes for API keys and tokens. The request arrives as `agent.custom_tool_use` for a custom tool you declared, and the answer returns as `user.custom_tool_result`.